The support bot for a bicycle retailer runs on Claude, and its maintainer has rewritten the system prompt six times this month. Each version "feels better" for a day, then a customer complaint sends him back to edit again. He has no test set and no score.

He might reach for `/claude-api hillclimb`, the flow that improves a Claude-powered app round by round against a fixed eval (a script that runs set prompts through the app and scores the results). That flow stops at its first step when no eval exists, because hill-climbing without an eval is just editing and hoping, which describes his month well.

The right order is to run `/claude-api build-eval` first. He returns to hill-climbing when he has two things: an eval script he can run, and a baseline number for the bot as it stands today.